An open-source maintainer keeps rejecting AI-written contributions over decisions that should have been discussed before anyone started coding. Anthropic's May 27, 2026 article on CodeRabbit noted that in an AI-native coding workflow, many decisions that used to surface during code review are now made earlier, in the planning layer, and that a plan the team reviews and aligns on before code generation catches mistakes early. David Loker, CodeRabbit's VP of AI, called what his company built using the Claude ecosystem "a team-wide planning system" in which "the plan itself becomes a quality gate." He claimed that when the plan's quality is really good upfront, the downstream effect is very pronounced: "You end up with a lot better code at the end of it."